**Q: I'm adding Linked billing to our product and keep seeing "PAR" and `request_uri`. What are they, and do I need them?**

PAR stands for pushed authorization request, standardized in RFC 9126. In Claude Platform OAuth, which is in beta, it's a request in which your back end sends the authorization parameters to `auth.claude.com` and receives a `request_uri` in return. You then use that `request_uri` in the browser redirect. The PAR endpoint is `https://auth.claude.com/v1/oauth/par`.

For Linked billing you do need it: PAR is required there. If the `request_uri` has expired or was already used, `auth.claude.com` shows an error page without redirecting the browser, and you start over with a new pushed authorization request.